**Moving from Claude Opus 4.7 to Claude Opus 5.6. Thought I'd keep Claude Opus 4.7 around as the advisor. Any catch?**

There are two. With Claude Opus 5.6, the advisor tool (beta) needs a supported advisor, the model that supplies the advice. The API rejects Sonnet models, Haiku models and Opus models before Claude Opus 5, which rules out Claude Opus 4.7. A request that names an unsupported advisor can return a 400 error.

The second catch appears once you pick a supported one: every supported advisor returns its advice encrypted. Code coming from Claude Opus 4.8, 4.7, 4.6 or Claude Sonnet 5 that reads the advice text needs updating, so check yours for anything that parses or prints it.